**Is there an API call that shows every member's spend cap and how much they've used so far? We're on Claude Enterprise.**

Yes. The Claude API has an endpoint called List Effective Spend Limits, `GET /v1/organizations/spend_limits/effective`. For each member of your organization it reports the effective spend limit and the period-to-date spend, so you see the cap and the usage against it side by side.

```bash
curl https://api.anthropic.com/v1/organizations/spend_limits/effective \
    -H 'anthropic-version: 2026-10-21' \
    -H "Authorization: Bearer $ANTHROPIC_API_KEY"
```

Your plan qualifies, because the endpoint is supported for Claude Enterprise organizations. It is not supported for Claude Console organizations, so the same request won't serve as a per-member report for a Console organization.